An issue in a brief can sometimes be argued in two different ways, and choosing between them is a strategic call. That call is left to the partner: Claude is told to flag both routes and let the partner select one. The rule appears in brief-section-drafter, the drafting skill in the litigation-legal plugin of Anthropic's claude-for-legal repository, which lists deciding strategy as something it does not do.